There are two moments at which a Claude Platform agent can stop intermediate tool results from weighing on its context. The late moment is after `tool_result` blocks have landed in the conversation history and gone stale, when context editing can remove them. The early moment is before they arrive at all: if the tool calls run inside a script in Anthropic's code execution sandbox, their intermediate results stay out of the history entirely. That early route is programmatic tool calling.